Two of the three quick checks for Claude prompt caching can be made by inspecting the request: confirm that cache breakpoints are set, then confirm that nothing dynamic sits inside the cached prefix. The third needs real Claude API responses, because it asks whether the cache is being read at all. A healthy app shows a value above zero in the field `cache_read_input_tokens`. A zero there means the app has not passed the health check, even when the other two conditions appear to hold.